"Is a stock cluster enough?" asks the infrastructure lead of a math-homework helper whose agent executes scripts that students paste in. The plan is to host Claude Managed Agents (beta) sessions with `cma-sandboxes`, Anthropic's Helm chart that starts one pod per session.

A stock cluster may lack what the chart's isolation depends on. Each pod runs under gVisor, sits behind the chart's network policies, and has its own filesystem and resource limits. The cluster has to provide these pieces before the install:

1. Nodes that run gVisor.
2. A network plugin that enforces NetworkPolicy.
3. The Agent Sandbox controller, which on Google Kubernetes Engine (GKE) is the Agent Sandbox add-on.

The chart's install guide, in the `anthropics/anthropic-cli` repository on GitHub, gives the setup steps for each kind of cluster.